**Reasoning in a scratchpad before the label**

To make Claude Haiku 5.5 argue its case before choosing a ticket category, the Claude Cookbook's "Classification with Claude" guide requests step-by-step thinking that weighs all provided information and forms a concrete argument. The required reply shape is `<response><scratchpad>Your thoughts and analysis go here</scratchpad><category>The category label you chose goes here</category></response>`. Category definitions, the ticket and retrieved similar examples stay in the prompt as in the retrieval-augmented (RAG) version, and the stop sequence is unchanged in the Anthropic Python SDK call:

```python
response = client.messages.create(
    messages=[{"role": "user", "content": prompt}],
    stop_sequences=["</category>"],
    max_tokens=4096,
    model="claude-haiku-5-5",
)
```

The function that combines retrieval with this scratchpad is `rag_chain_of_thought_classify`.